**Whose permissions Claude uses in a 3B tenant**

When Claude builds workflows or manages a workspace in a 3B tenant, the permissions in effect are those of the person who signed in, and they apply across the spaces open to that person. The reason is the login method: the user authenticates over OAuth with their own 3B account. This arrangement is described in the Claude marketplace listing for the Tines 3B connector.